After editing her local copy of an installer for development containers, an open-source contributor wants to check that her change did not break anything. The project is Anthropic's GitHub repository anthropics/devcontainer-features, which contains a Dev Container Feature that installs the Claude Code CLI.

The tool for this job is the dev container CLI, found at github.com/devcontainers/cli, which can be used to build and test the feature. The test command is:

```bash
# Test the feature
devcontainer features test -f claude-code .
```

In that command, `claude-code` follows the `-f` flag and matches the name of the feature, and the line ends with a single dot. The feature she edited is in `src/claude-code`, and the automated tests for it are in the repository's `test` directory.